Retention and conflicts purposes are why a finished matter remains readable in the litigation-legal plugin from Anthropic's claude-for-legal repository. Nothing is deleted when a matter ends. Its folder is relocated to `matters/_archived/<slug>/` under `~/.claude/plugins/config/claude-for-legal/litigation-legal/`, and the date of closing goes into `history.md`, the matter's dated log. The subcommand that does this archiving is `/litigation-legal:matter-workspace close <slug>`.